Running a task at a set time each day takes the `alarms` permission, and telling you it is done or needs action takes `notifications`, with `offscreen` supplying the sound. Preferences survive a browser restart through `storage`, the panel next to the page comes from `sidePanel`, and fetching and opening website files on request uses `downloads`. Anthropic's servers can identify the extension, for usage insight and troubleshooting, through `declarativeNetRequestWithHostAccess`. Integration with Claude Code or Claude Desktop on the same computer will use `nativeMessaging` after Anthropic turns that capability on. Installing Claude in Chrome requires granting all of these.